A graduate student wants to try Anthropic's cost-cutting techniques on her own laptop, with a limited balance of API credits. The Claude Cookbook notebook "Cost Optimization on the Claude API" needs little setup. She creates a `.env` file in the notebook's directory containing her Anthropic API key:

```
ANTHROPIC_API_KEY=your-anthropic-api-key
```

Next she installs the dependencies, including Anthropic's Python SDK:

```python
%pip install --upgrade anthropic matplotlib pillow python-dotenv
```

Then she loads the key and creates the client:

```python
import anthropic
from dotenv import load_dotenv

load_dotenv()
client = anthropic.Anthropic()
```

Before she runs every cell, the price matters: going through the notebook top to bottom costs about $40 in API credits. The notebook recommends running cells live only when she wants to experiment with the inputs.